An executive assistant keeps adjusting who may see or edit a manager's Zoom calendar, and a developer on her team offers to build a small tool for it. He needs the permissions for adding, reading, changing and removing those access rules.

Zoom Calendar handles them through its ACL (access control list) endpoints. The granular scopes reference in the Zoom plugin from Anthropic's knowledge-work-plugins repository lists each with an unsuffixed OAuth scope or its `:admin` variant:

- Create a new ACL rule: `calendar:write:acl`
- Get the specified ACL rule: `calendar:read:acl`
- Update the specified ACL rule: `calendar:update:acl`
- Delete an existing ACL rule: `calendar:delete:acl`
- List ACL rules of specified calendar: `calendar:read:list_acl`

The suffixed form looks like `calendar:write:acl:admin`. No `:master` variant appears for these five endpoints.